**Top-level cache control and the 1 hour TTL in the Ruby SDK**

Top-level cache control, also called automatic caching, was added to the Anthropic Ruby SDK in version 1.23.0 on 2026-02-19. It came about six months after another caching milestone: the 1 hour TTL (time to live) option for cache control became generally available in version 1.7.0, released 2025-08-13. The two features arrived separately, so each has its own minimum version.